Tracing each figure back to the document that produced it is the property one partner emphasized for estate and tax questions asked inside Claude. In its quote for Anthropic's announcement of Claude for Financial Advisors, the company said advisors already trust it as the system of record for clients' estate and tax positions, and that this record can respond to questions directly within Claude. That partner is Wealth.com.